"Analytics API key" is the name for an Enterprise Admin API key that was created in claude.ai and carries the `read:analytics` scope. It is how requests to the Claude Enterprise Analytics API authenticate. One role controls the whole setup: only the primary owner of the Claude Enterprise organization can turn on the Analytics API, and only the primary owner can create these keys.